Telling a Claude Managed Agent when its work is finished calls for a `description` of the goal, a rubric, a grader and a bound on iterations, given as `max_iterations`. The launch-your-agent skill writes this material into `outcome.md`, `first_prompt.txt` and `kickoff.json`, and at launch it goes out as an event of type `user.define_outcome`. Claude Managed Agents calls this definition of "done" an Outcome.